**Worked example: from a received letter to a firm response**

Suppose an in-house IP counsel uses the ip-legal plugin from Anthropic's claude-for-legal repository and receives a cease-and-desist letter. She starts the `/ip-legal:cease-desist` skill in receive mode, which triages incoming letters:

```
/ip-legal:cease-desist --receive ~/Downloads/incoming-cd-acme.pdf
```

The skill has Claude assess the letter and write a triage memo that lists options and a recommendation. In this example the memo recommends option C, "Respond firmly." Receive mode then reaches its last step, Step 7 ("Hand off"), where routing depends on both the recommendation and the user's confirmation. She confirms.

For this outcome the skill directs Claude to pass the work to send mode, carrying the context over so that it is pre-populated as a response letter:

```
/ip-legal:cease-desist --send
```

Having just completed a triage does not excuse her from the send-mode gate, the checkpoint that runs before a final draft is written to disk and that surfaces the approver and automatic escalations from her approval matrix. The hand-off triggers that gate anew. If she looked for a shortcut she would not find one, since the skill provides no `--skip-gate` flag. It states that the gate runs every time, and that even if such a flag existed, the skip would be logged in the draft file.

At the end she has a draft response. The skill is limited to drafting and does not send letters, so once the response is approved, she sends it herself.